# Design note: `main` and `chatLoop` in the Kotlin MCP client

The Kotlin client from the Model Context Protocol (MCP) tutorial treats startup errors and per-query errors differently. Startup problems stop the program, while a failed query leaves the chat running.

```kotlin
fun main(args: Array<String>) = runBlocking {
    require(args.isNotEmpty()) { "Usage: java -jar <path> <path_to_server_script>" }

    val apiKey = System.getenv("ANTHROPIC_API_KEY")
    require(!apiKey.isNullOrBlank()) { "ANTHROPIC_API_KEY environment variable is not set" }

    val client = MCPClient(apiKey)
    client.use {
        client.connectToServer(args.first())
        client.chatLoop()
    }
}
```

Running inside `runBlocking`, `main` demands a server path and a non-blank key before it creates `MCPClient`, the tutorial's client class. It then connects and enters the chat within `client.use`. Reading the key from the environment follows the advice against hardcoding it. Environment variables, `local.properties` and secret managers are all proper homes for secrets, and `.env` files guarded by `.gitignore` rules suit local development.

The body of `suspend fun chatLoop()` handles one query per pass:

```kotlin
while (true) {
    print("\nQuery: ")
    val message = readlnOrNull() ?: break
    if (message.trim().lowercase() == "quit") break

    try {
        val response = processQuery(message)
        println("\n$response")
    } catch (e: Exception) {
        println("\nError: ${e.message}")
    }
}
```

Two events end the loop: end of input, and the word `quit` in any letter case with surrounding whitespace ignored. An exception from `processQuery`, the function that sends the query to Claude and runs tools, is printed and the prompt returns.

Extensions of this client should keep `try-catch` around external tool and API calls that can throw, represent errors explicitly with Kotlin types, produce clear and meaningful messages, and recover gracefully from timeouts and connection issues.